**Q: We delisted our plugin from Anthropic's directory a while ago and now want it back. Can I just flip it on again before our launch tomorrow?**

You can ask for it back, but it isn't an instant switch. Open the plugin's page in the developer portal at claude.ai/directory/manage and select **Relist plugin**. That sends a request, which the directory may apply directly or pass to a reviewer. The request can also be declined.

Since you don't control which of those happens, don't assume that the plugin will be listed again in time for tomorrow's launch.